**Media timing, device changes and denied permissions in a macOS Video SDK app**

Starting and stopping media should stay tied to session callbacks in a macOS app built on the Zoom Video SDK. Such an app should also deal cleanly with two situations: switching devices on the desktop, and having a permission denied. This advice comes from the notes attached to the macOS Session Join Pattern, an example in the Zoom plugin for Claude in the anthropics/knowledge-work-plugins repository.